Every afternoon, a freelance web designer runs Prettier by hand on the files Claude Code touched, because his client's repository expects consistent formatting. He would like to stop having to remember.

Claude Code hooks fit this job. They are shell commands that Claude Code itself runs at set points, so the step does not depend on the model choosing to do it. He adds a `PostToolUse` hook to a settings file such as `~/.claude/settings.json`, replacing the `...` with his own arguments:

```json
{
  "hooks": {
    "PostToolUse": [
      {
        "matcher": "Edit|Write",
        "hooks": [
          { "type": "command", "command": "prettier --write ..." }
        ]
      }
    ]
  }
}
```

The `matcher` value is the filter. `"Edit|Write"` fires only when Claude uses the `Edit` or `Write` tool, and not for `Bash`, `Read` or any other tool. Files that Claude changes through shell commands therefore do not trigger this hook.